A developer who finds themselves writing a regular expression to pull a decision out of Claude's prose has hit a clear warning sign. The code is trying to rebuild structured intent from free-form text. With the Claude API, the fix is to move that structure into a tool schema, the definition of a tool's inputs, so that the decision reaches the application as a tool call.